**What shape does a tool definition take in the Claude Messages API?**

*I have a function that fetches a record by ID. I assumed I'd just pass Claude its name and a list of argument names. Is that enough?*

The arguments are described with a JSON Schema instead of a list. A tool definition for the Claude Messages API has a `name`, a `description` and an `input_schema`. The Python SDK types this dictionary as `ToolParam`:

```python
get_record: ToolParam = {
    "name": "get_record",
    "description": "Get a product or supplier record by ID.",
    "input_schema": {
        "type": "object",
        "properties": {"id": {"type": "string"}},
        "required": ["id"],
    },
}
```

Here the input is an object with one string property, `id`, which is marked as required. Pass the definition to `client.messages.create` as `tools=[get_record]`.